Neither setup path for HIPAA readiness, self-serve in the Claude Console or a negotiated Business Associate Agreement (BAA), is open to some Claude API organizations. For them the Console hides the **HIPAA compliance** card, and the remedy is to run protected health information (PHI) workloads in a separate organization. The cause is a record held by Anthropic stating that the organization doesn't process PHI, added when the company confirmed this in order to get Enterprise Frontier Safeguards (EFS).